**`client.beta.organization.workspaces.update` with the `efs-2026-10-01` beta**

`client.beta.organization.workspaces.update` in the Python SDK sends `POST /v1/organizations/workspaces/{workspace_id}`. With the beta `efs-2026-10-01`, it attaches an activated Google Cloud Storage bucket to a workspace for Enterprise Frontier Safeguards (EFS, beta). The `estrg_` ID identifies the External Storage, Anthropic's record of your bucket, which can't be deleted after the first successful attach. Check that `inference_data_privacy` and `safeguards_storage` are set on the result before reading the type.

```python
import anthropic

client = anthropic.Anthropic()

workspace = client.beta.organization.workspaces.update(
    "wrkspc_01AbCdEfGhJkLmNpQrStUvWx",
    inference_data_privacy={
        "safeguards_storage": {
            "type": "external",
            "external_storage_id": "estrg_01SDCCSbTxrXDpWc1phhtcfK",
        },
        "human_review": {"type": "disabled"},
    },
    betas=["efs-2026-10-01"],
)

privacy = workspace.inference_data_privacy
if privacy and privacy.safeguards_storage:
    print(f"safeguards_storage: {privacy.safeguards_storage.type}")
```